**Q: Our Claude app scores fine on its eval, but it's pricier and slower than I'd like. I figured I'd loop on trimming the prompt. Is that where the gains are?**

Usually the biggest levers for cost or latency are model choice and API parameters: `effort`, `max_tokens` and caching. When you hill-climb a Claude app (change something, re-run a fixed eval, repeat) with either goal, state explicitly whether those levers are in or out of scope before the first round.

Either answer can be recorded. If you scope the climb to the system prompt only, you are excluding the changes that tend to move cost and latency most, so make that exclusion on purpose. If the model and parameters may change, say so in the agreed scope.